**Quick test for whether a job needs subagents?**

*New to Claude Managed Agents. I'd like a rule of thumb instead of guessing each time.*

Check for two signs, either of which favors a multiagent session (a beta feature where a coordinator agent delegates to other agents) over one long single-threaded loop.

The first is that the work splits into independent pieces: several sources to research, many files or records to process, or any request shaped like "look into N things, then summarize." The second is that one piece alone demands so much reading that it would fill the agent's context, which makes it worth handing to a thread with a fresh window.

An agent that answers questions one at a time, such as a support agent, is the exception. It works out each answer itself, though it may still delegate heavy reading for a question.